**Pre-send check for a programmatic tool calling follow-up**

Before a Go program sends a tool's output back to the Claude API during programmatic tool calling, two things are worth verifying. Is the container id on the request? Without it, the API rejects the call. Does the user message hold anything besides `tool_result` blocks, such as a text note? If so, that content has to come out. Both conditions apply whenever the previous response returned a pending call, which the Go SDK delivers as a `ToolUseBlock` for a tool that sets `AllowedCallers`.